**Seeing which search method found each result**

Dmitri leads a small platform team that runs Elasticsearch alongside a vector store for a Claude-based wiki assistant. He wants evidence that the keyword side contributes anything, and he has been comparing result lists in a spreadsheet.

The Python function `retrieve_advanced` in the Claude Cookbook guide "Enhancing RAG with contextual retrieval" (September 13, 2024) reports this directly. It merges semantic search with BM25 keyword search and returns three values.

```python
final_results, semantic_count, bm25_count = retrieve_advanced(query, db, es_bm25, k)
```

Each entry in `final_results` holds `chunk`, `score`, `from_semantic` and `from_bm25`. The two counts summarize the origins. A result found by only one method adds 1 to that method's count, and a result found by both adds 0.5 to each. If ten results include six found by both, three by semantic search alone and one by BM25 alone, `semantic_count` is 6 and `bm25_count` is 4.